**Q: I've monitored trials for years, and my understanding is that an event can be an SAE with no death, no threat to life and no hospital stay. Does the clinical-trial-protocol skill's template agree?**

It does. The example serious adverse event (SAE) definition in the NIH/FDA template of Anthropic's clinical-trial-protocol skill (anthropics/healthcare repository), drawn from 21 CFR 312.32(a), says important medical events that may not result in death, be life-threatening or require hospitalization may be considered serious. The condition is that, based on appropriate medical judgment, they may jeopardize the participant and may require medical or surgical intervention to prevent one of the outcomes listed in the definition, such as death, inpatient hospitalization, or persistent or significant incapacity.